Effort levels on Claude Platform form a five-step scale for the effort parameter: `low`, `medium`, `high`, `xhigh` and `max`, ordered from most token-efficient to most capable. Each step up spends more tokens to gain capability, and each step down trades some capability for faster, cheaper responses. `xhigh` and `max` are missing on some models. The general description of each level is only a guide: when a model has its own recommended effort levels that differ, those recommendations win.